**Q: My proof of concept with async tools works nicely: one deploy, one follow-up message, clean exit. Can I drop that loop into our real application unchanged?**

Check its assumptions first. A simple async-tools loop for Claude Managed Agents (beta, header `managed-agents-2026-04-01`) reads the session's event stream and breaks at the first `session.status_idle` event whose stop reason isn't `requires_action`, the reason that means a call still waits on your client. That logic assumes three things: one tool call, no budget, and no other call waiting on you. Compare those with what your application actually does.

The application also needs to handle failures, such as a stream that ends early. If the loop starts tools without checking each call's permission outcome, use it only with tools on `always_allow`.